**How to build a persistent shell for Claude's bash tool in Python**

Claude's bash tool (`bash_20250124`) relies on your application to execute the commands Claude requests. This Python class keeps one bash process alive and sends every command to it.

```python
import subprocess
import uuid


class BashSession:
    def __init__(self):
        keys = ["ANTHROPIC_API_KEY", "ANTHROPIC_AUTH_TOKEN", "ANTHROPIC_IDENTITY_TOKEN"]
        unset = [arg for key in keys for arg in ("-u", key)]
        self.process = subprocess.Popen(
            ["/usr/bin/env", *unset, "/bin/bash"],
            stdin=subprocess.PIPE,
            stdout=subprocess.PIPE,
            stderr=subprocess.STDOUT,
            start_new_session=True,
            text=True,
        )

    def execute_command(self, command):
        sentinel = f"__CLAUDE_BASH_DONE_{uuid.uuid4().hex}__"
        self.process.stdin.write(f"{command}\necho {sentinel}\n")
        self.process.stdin.flush()

        output = []
        for line in self.process.stdout:
            if sentinel in line:
                break
            output.append(line)
        return "".join(output)
```

1. **Strip the credentials.** Bash is launched through `/usr/bin/env` with one `-u` argument per variable. Commands from Claude therefore don't inherit the API key, the auth token or the identity token.
2. **Open pipes to one process.** Since each command goes to the same shell, state such as the working directory survives. After `cd /tmp && pwd`, a plain `pwd` still answers `/tmp`.
3. **Merge the streams.** `stderr=subprocess.STDOUT` puts errors into the normal output in order, at the point where they happened.
4. **Mark the end of output.** A pipe to a running process never reports end-of-file, so reading until EOF cannot work. The method appends an `echo` of a sentinel, a marker string generated fresh for each call, flushes stdin, and collects lines until one contains that marker.

The class has no timeout yet, and a complete implementation needs one.